Ten good tasks is a sufficient starting size for the eval that compares a multi-agent system with a single agent loop, provided the tasks form one shared set that runs end to end. That figure comes from the Baseline step of the single-agent-loop-kit skill. When what the team already has cannot supply such a set, whether nothing exists or only component-level evals do, Claude constructs it during this step with the person's involvement.